**Lab exercise: prove that a server refuses workflows**

**Goal.** Disable dynamic workflows on a self-hosted Claude Managed Agents server and verify the result. Dynamic workflows are a beta feature in which an agent writes a script that starts many agents, and the server executes it as a workflow run.

**Why timing matters.** Doing this before any run has happened preserves the option to roll back to a release that predates the feature. After a first run, that rollback needs a backup from before the run, and later changes are lost.

**Part A: prepare the agents.** List the agents and pick out those of multiagent type `multiagent_20261001`. Their owners turn workflows off in the agent's workflow settings. Next, look for scheduled deployments and clients that use an earlier version of those agents, and ask their creators to move to the new version.

**Part B: change the server.** Only now set `enabled: false` under `workflows:` in the settings file, not in `.env`, and apply the change. Runs that are already open keep going until they finish or are ended.

**Part C: test.** Attempt to create an agent with this multiagent configuration:

```json
{ "type": "multiagent_20261001", "workflows": { "type": "enabled" } }
```

**Expected result.** The request fails with a `400` error whose text includes `this server runs no workflows`. In this exercise the error is the sign of success.

**Discussion question.** What happens if Part B is done before Part A? While the feature is off, no session can start with an agent that still has workflows, so those agents stop being usable until they are updated.